The string `multiagent_20261001` goes in the `type` field of an agent's `multiagent` object when dynamic workflows are configured in Claude Managed Agents. Dynamic workflows are background runs in which the agent runs many agents in phases. The configuration reads:

```
multiagent: {type: "multiagent_20261001", workflows: {type: "enabled"}}
```

There are two `type` fields here: the outer one holds `multiagent_20261001`, and the inner one, under `workflows`, holds `enabled`.